**Company policy reaches the laptops but not the cloud**

Daniel administers developer machines for his company. He has pushed Claude Code policy to every laptop through an MDM profile, and on a few machines through a `managed-settings.json` file. An engineer then shows him that a Claude Code cloud session doesn't follow that policy.

Both of Daniel's delivery methods put managed settings, the settings an organization enforces, on a device. A cloud session runs on another machine, in a cloud environment, so a `managed-settings.json` file or MDM profile on the engineer's device never gets to it.

The feature that fits is server-managed settings, which an organization delivers from the claude.ai console. These do reach cloud sessions. Daniel should put the policy there as well, and confirm that the kinds of cloud session his engineers use are among the surfaces that server-managed settings cover, since coverage determines which cloud sessions receive them.